The invite-link helper in the Zoom Meeting SDK Web skill, from the partner-built Zoom plugin in Anthropic's knowledge-work-plugins repository, lets users paste a full Zoom invite link into the meeting number field. It attaches an `input` event listener to the `meeting_number` element, strips non-digit characters with `replace`, and then matches `/([0-9]{9,11})/` to pull out the meeting number, which is 9 to 11 digits long.

```javascript
document.getElementById('meeting_number').addEventListener('input', (e) => {
  let meetingNumber = e.target.value.replace(/([^0-9])+/i, '');
  if (meetingNumber.match(/([0-9]{9,11})/)) {
    meetingNumber = meetingNumber.match(/([0-9]{9,11})/)[1];
  }
});
```